**Checking an organization's roles from a terminal**

A quick look at the RBAC (role-based access control) Roles in a Claude Enterprise organization takes one curl command against the Claude API, with the key passed as `Bearer $ANTHROPIC_API_KEY`:

```bash
curl https://api.anthropic.com/v1/organizations/rbac_roles -H 'anthropic-version: 2026-10-21' -H "Authorization: Bearer $ANTHROPIC_API_KEY"
```

Including the `anthropic-version` header is not required on this call. The operation being invoked is List RBAC Roles in the beta organization API, and organizations outside Claude Enterprise do not have access to it.